Kenji works in Claude Code's fullscreen mode over long terminal sessions. For a while he pressed a shortcut to wipe the visible conversation before starting something new. After updating, the same keys leave everything on screen, and he suspects a broken keyboard setup.

The behavior was reverted on purpose. Version 2.1.260 had made `ctrl+l` / `cmd+k` clear the transcript view in fullscreen mode. Claude Code 2.1.280, released September 22, 2026, reverted that change, so those keys went back to redrawing the screen. On 2.1.280 Kenji should expect `ctrl+l` or `cmd+k` to repaint the display and leave the transcript view uncleared.

If a teammate's keys still clear the view, comparing versions will show whether they are on a build from before the revert:

```bash
claude --version
```